**I've updated Claude Code on the Agent Proxy VM. Can I fetch the new proxy version before restarting, without changing what's running?**

Yes. The `download` subcommand gets the self-hosted Agent Proxy version that the new Claude Code pins. Run it as the proxy's account, with the account and path from your systemd unit:

```bash
sudo -u agent-proxy -H /var/lib/agent-proxy/.local/bin/claude self-hosted-agent-proxy download --key-file /etc/agent-proxy/agent-proxy-key
```

The output is `downloaded` or `already cached:`. Either way, the running proxy keeps its current version until it restarts. Use the same key file and corporate egress proxy settings that you use for the `doctor` subcommand, and if the unit sets `XDG_DATA_HOME`, add `env XDG_DATA_HOME=<path>` after `-H`.